**Q: Must I use an SDK to set up an agent in Claude Managed Agents, or does the command line work? If Python is an option, what's the method?**

All of those routes work: curl, the `ant` CLI, or an SDK. In the Python SDK the method is `client.beta.agents.create`, under `beta`, matching the feature's beta status. With `client` already set up, this call creates a coding agent on `claude-opus-5-6` with the pre-built agent toolset:

```python
agent = client.beta.agents.create(
    name="Coding Assistant",
    model="claude-opus-5-6",
    system="You are a helpful coding agent.",
    tools=[
        {"type": "agent_toolset_20260401"},
    ],
)
```

The single `tools` entry gives the agent abilities such as writing code, reading files, and searching the web.